# Pairing Session: A No-Argument Client That Cannot Authenticate

*Two engineers debug a Python SDK service on EKS. It reaches the Claude API through Workload Identity Federation (WIF), which exchanges the pod's identity token for an Anthropic access token.*

**Maya:** The code is only `anthropic.Anthropic()`. Is that the bug?

**Tomas:** No. With `ANTHROPIC_IDENTITY_TOKEN_FILE`, `ANTHROPIC_FEDERATION_RULE_ID`, `ANTHROPIC_ORGANIZATION_ID`, `ANTHROPIC_SERVICE_ACCOUNT_ID` and `ANTHROPIC_WORKSPACE_ID` in the Pod spec, the SDK reads them automatically. Take the SDK out and run the exchange from inside the pod:

```bash
JWT=$(cat "$ANTHROPIC_IDENTITY_TOKEN_FILE")

curl -sS https://api.anthropic.com/v1/oauth/token \
  -H "content-type: application/json" \
  -d @- <<JSON
{
  "grant_type": "urn:ietf:params:oauth:grant-type:jwt-bearer",
  "assertion": "$JWT",
  "federation_rule_id": "$ANTHROPIC_FEDERATION_RULE_ID",
  "organization_id": "$ANTHROPIC_ORGANIZATION_ID",
  "service_account_id": "$ANTHROPIC_SERVICE_ACCOUNT_ID",
  "workspace_id": "$ANTHROPIC_WORKSPACE_ID"
}
JSON
```

**Maya:** What would a good answer look like?

**Tomas:** An `access_token` starting with `sk-ant-oat01-`, plus `expires_in` in seconds.

**Maya:** I got `401`, `authentication_error`, message `Authentication failed`. Nothing more.

**Tomas:** That response is opaque. The deny reason is on the authentication history page of the Claude Console, `platform.claude.com/keys/workload-identity?tab=history`. While it loads, check which file the variable names. On EKS the most common cause is an `aud` claim that differs from the rule's audience.

**Maya:** It points at the same path as `AWS_WEB_IDENTITY_TOKEN_FILE`.

**Tomas:** That is the default token from IAM roles for service accounts (IRSA), with audience `sts.amazonaws.com`. It is for AWS calls, not this exchange. Project a dedicated service-account token with `audience: https://api.anthropic.com`, mount it at its own path, and set `ANTHROPIC_IDENTITY_TOKEN_FILE` to that file.